**Dropped previews in the road trip planner quickstart**

The road trip planner quickstart in anthropics/claude-quickstarts handles two edge cases of Claude Managed Agents previews, the partial events that stream a reply before its buffered event lands. If the client attached mid-generation and never saw a preview open, a delta for that preview is dropped, and the buffered event delivers the whole message. If a model request errors, its buffered event is never produced, so the request's terminal `span.model_request_end` drops the in-progress snapshot instead.